A CI job for a podcast show-notes tool reports success, yet the agent it created has no system prompt. The job passed the name and model as flags and piped the remaining fields in from a generator script.

This matches what the `ant` CLI, Anthropic's shell tool for the Claude API, does when it misses a body on stdin, which happens if nothing arrives within 10 ms. If a required field is missing as a result, `ant` usually fails with a `Required flag` error. Otherwise it sends the request without the body and gives no warning. A success therefore doesn't show that the body arrived.

The fix is to have the body ready at startup, through a heredoc, `< file`, or a bash/zsh here-string:

```sh
body=$(python3 gen.py) && ant beta:agents create \
  --name "Show Notes" --model '{id: claude-sonnet-5-6}' <<<"$body"
```

`beta:agents` is the beta Managed Agents resource.